**`user_profile_id` in `anthropic_workspace`**

`user_profile_id` is a read-only String attribute of the Anthropic Terraform provider's `anthropic_workspace` data source. It gives the ID of the user profile attached to the Workspace, or null if the Workspace has none. The attachment has a consequence for API traffic: every inference request through a Workspace that has a user profile must name that profile.